**Troubleshooting: Claude Code and Cowork features missing under the HIPAA configuration**

*Applies to:* Claude Enterprise organizations with the HIPAA configuration applied, the setting that brings local Claude Code and Cowork sessions under Anthropic's Business Associate Agreement (BAA). A feature described as not available is off, and no setting turns it on.

**A Claude Code session won't start in the cloud or on a phone.** Every feature that runs a session in the cloud or controls one remotely is unavailable. That rules out Claude Code cloud sessions, including those started from Claude Code on the web or Claude Desktop. It also rules out Claude Code in the Claude mobile app and Cowork in the cloud. Self-hosted environments, which run cloud sessions on your own infrastructure, are unavailable too.

**A local session can't be continued from a phone or browser.** That feature is Claude Code Remote Control, which isn't available. The same holds for session sharing links, for Dispatch (the Cowork agent that runs tasks in the background), and for computer access, which lets cloud sessions and cloud scheduled tasks use a linked computer's files, apps, and browser.

**GitHub pull requests get no Claude review.** Claude Code Review is not available, and neither is Claude Security, the managed service that monitors repositories.

**A scheduled task can't be set to run in the cloud.** Cloud scheduled tasks are unavailable. Scheduled tasks in Cowork and in the Code tab of Claude Desktop that run on the member's computer are available and covered under the BAA.

**The built-in browser is missing.** It isn't available in Cowork or the Code tab, though the Code tab's Preview pane still opens local development servers. Computer use (where Claude controls the screen), screenshot capture into Cowork, and Developer mode in Claude Desktop are unavailable as well.